**Starting bucket setup over with a new name**

Some customer-owned storage problems in Enterprise Frontier Safeguards (beta) require a restart: remove the storage destination (Anthropic's record of your Google Cloud Storage bucket), choose a different bucket name, and work in a fresh empty folder. Restarting doesn't clean up the first Terraform apply, whose key and roles stay put. This path applies when the name is already taken. It also applies when the Claude Console's **Test setup** or the Admin API's activate request says another organization has used the bucket, and then the first apply's bucket stays where it is as well.